A hospital group's operations director finds four nearly identical sets of Claude instructions for drafting meeting summaries, two of them poorly written. Her first instinct is to stop staff from creating their own.

These are Claude skills, instructions for a specific task, and Anthropic suggests three measures against duplicates and low quality:

- Namespace skills by department.
- Run quarterly curation reviews, in which the best skills are promoted, stale ones are archived and duplicates are merged.
- Use the champion model, in which trusted power users build and curate for their teams.

A ban is not needed. For most teams, the best balance is the guided-creation posture: people can create skills freely, but promotion to org level goes through a review. Under that posture her staff keep experimenting, while only reviewed skills reach the whole organization.